`claude mcp` commands in Claude Code accept MCP server names made only of letters, numbers, hyphens, and underscores. Claude Desktop is more permissive and allows characters such as spaces and periods. As a result, this name check is the most common reason `claude mcp add-from-claude-desktop` can't import a selected server. An import can also fail because the server's configuration doesn't pass validation, or because your organization's MCP policy blocks the server.